A freelance analyst, Tomasz, has two clients with different arrangements. One sends him downloaded reports every Monday. The other wants him to work on the live account, but nothing should be altered there until Tomasz has said yes to it.

Google Analytics Skills by PaidSync.ai, a Claude marketplace plugin for Google Analytics 4 (GA4), supports both ways of working. Its skills can run from GA4 exports, which suits the first client's weekly files. They can also run live through the PaidSync connector that comes bundled with the plugin, which suits the second client.

On the question of edits, the plugin's listing says that the skills ask for the user's approval before any change. Tomasz is therefore asked first, according to that listing, whenever a skill wants to modify something.